**Q: Pushed the change to turn off server-side Auto mode checks. How do I verify that a Claude Desktop device got it?**

First have the user quit and reopen Claude Desktop, because a change to `inferenceGatewayAutoModeServerChecks` takes effect only then. On the device, go to **Help > Troubleshooting > Generate Diagnostic Report** and select **Export to file**. Open the saved `.zip` file and read `managed-config.txt`. The setting is off if the file lists this line:

```
inferenceGatewayAutoModeServerChecks = false
```

With the setting off on an LLM gateway deployment, Claude Code's built-in safety check reviews Auto mode's actions in place of the model provider. That lasts until the built-in check ends for all organizations on February 16, 2027.